A plant geneticist has a free afternoon to rethink her project with an AI tool and wants to arrive with the right notes. The Parameter Fixation Strategy skill in Anthropic's bio-research plugin, which is used with Cowork or installed directly in Claude Code, begins Phase 1 by asking the scientist for four things:

1. The current project description.
2. A list of what she thinks is fixed versus floating.
3. Her lab's core expertise.
4. What aspect excites her most.

Fixed means a choice must stay, and floating means it could change. Phase 1 is a 10-minute Parameter Inventory that marks system, question, tool or method, application, timeline and resources as one or the other. Lab expertise and excitement matter later, when the skill asks which single parameter is the right one to fix.